**Why a user without admin rights can get around Claude Code policy**

An ordinary user on an unmanaged device, holding neither admin nor sudo privileges, is still able to sidestep a Claude Code policy that was delivered from Anthropic's servers. This limit applies to server-managed settings, the feature for Teams and Enterprise plans configured in the claude.ai console. Treat it as centralized policy enforcement that works on the client side, and don't rely on it as a security boundary.